# How to Prepare a Commit with the tres-data-collection-commit Skill

The `tres-data-collection-commit` skill in the TRES Finance plugin for Claude Code starts a Commit, the Tres Finance run that collects on-chain data for onboarded wallets. Three steps gather what is needed before the GraphQL mutation that triggers the run is sent. The skill tells Claude to take them in order and never to skip the ones where the user makes a selection, because capturing the user's collection intent before firing the mutation is the whole point of the skill.

**Step 1: confirm authentication.** Call the TRES MCP tool `get_viewer` to check that the user is authenticated, and note the `orgName` it returns. That name appears later in the confirmation summary, so the user can see which org the Commit will run against. Should `get_viewer` fail, tell the user that the TRES MCP is not connected and ask them to connect it before going further.

**Step 2: ask for the mode.** Put the question "What do you want to collect?" to the user, through the `AskUserQuestion` tool if it is available and as plain text otherwise. Record the reply in the GraphQL parameter `balancesOnly`: `false` means full data collection (transactions and current balances), and `true` means balances only.

**Step 3: ask for the scope.** Find out whether the Commit should cover every wallet in the org or only specific wallets. For every wallet, set `internalAccountIds` to `null`; leaving the field out of the mutation variables is an accepted alternative to passing `null`.